Anika's backup script handles her company's Claude-built web pages well but skips the finance team's budget spreadsheet and a written onboarding guide. For both, the script finds no version to download.

In results from `GET /v1/compliance/apps/code/artifacts`, the List Code Artifacts endpoint of the Claude Compliance API, a Claude Doc or a Claude Sheet has an empty `versions` array and a null `published_version_id`. Their versions hold only the web page that displays them, not the Doc's text or the Sheet's data.

Her script should branch on `artifact_type`. When the value is `claude_docs` or `claude_sheets`, it takes the Artifact's `id` and downloads the text or data here:

```
GET /v1/compliance/apps/code/artifacts/{artifact_id}/content?multi_file_format=zip
```

An empty `versions` array on a Doc or Sheet is normal and does not mean that the Artifact lacks content.